On her personal laptop, Hana's Claude Code mod changed a setting without trouble. At the logistics company where she works, signed in with the company's Enterprise login, the same mod seems to do nothing, and she has reinstalled it twice.

Reinstalling won't help if the built-in guard is the cause. On a Team or Enterprise login or a managed machine, that guard can skip a `settings.read` hook, the hook that changes or refuses settings reads, when the mod is one a user installs or loads with `--plugin-dir`.

Hana's first step is the Claude Code debug log, which shows whether the guard skipped her hook. If it did, the fix goes through her organization's administrator: she asks them to install the mod as one of the organization's mods.